**What the `get_alerts` tool requests and returns as text**

`get_alerts` is the weather alerts tool of the Model Context Protocol (MCP) weather server tutorial for the Python SDK (2.4.0 or higher). Its one parameter, `state`, is a two-letter US state code. The tool uppercases the code and requests `{NWS_API_BASE}/alerts/active/area/{state_code}` from the National Weather Service API through the `make_nws_request` helper. When alerts exist, each is turned into text by `format_alert`, and the pieces are joined with `\n---\n` to form the text content.

```python
NWS_API_BASE = "https://api.weather.gov"

state_code = state.upper()
url = f"{NWS_API_BASE}/alerts/active/area/{state_code}"
data = await make_nws_request(url)
```